# Worked example: one round of tracker updates

This hypothetical session shows the later steps of `expansion-update`, a skill in the employment-legal plugin of Anthropic's claude-for-legal repository. The skill updates an expansion tracker, the file listing the items in an international expansion project. Suppose the tracker holds three items, called A, B and C here. Item B depends on item A, and item C is `in-progress` with a due date that has already passed.

**The question.** The skill has Claude collect all changes through one prompt, which opens with "Which items have moved since we last looked?" Asking about A, then B, then C in turn is what the instructions rule out. The prompt also tells the user that new items can be added and due dates changed.

**The reply.** The user reports that item A is finished and mentions nothing else.

**Applying it.** Item A is newly marked `done`, so the instructions require a check on whether it unblocks anything. Item B was waiting on it and is flagged as now actionable.

**The overdue check.** An item is flagged when its due date has passed and it is still `open` or `in-progress`. Item C meets both conditions, so it is reported with its due date and owner in this format:

```
⚠️ Overdue: [item] — was due [date], owner: [owner]
```

**Closing.** The last instruction is to write the updated tracker and confirm the result: the number of items closed, the number still open, and the top open item as the next priority.

```
Tracker updated — [N] items closed, [N] still open.
Next priority: [top open item].
```